**Exact match or prefix match when identifying a session's product?**

Recognizing a Claude for Microsoft 365 session from Word, Outlook, Excel, or PowerPoint called for a prefix check, because its values began with `office_agents`. A Claude Science session had the single value `claude_science`. Claude Enterprise organizations could retrieve both kinds of transcript in beta from August 26, 2026, with the `read:compliance_user_data` scope and the Compliance Access Key they already held. The field carrying these values was `product_surface`, on sessions from the Compliance API local session endpoints.